Linked billing is an Anthropic feature, currently in beta, for platforms that build apps on Claude. A customer of the platform links its own Claude Console organization to the app through OAuth instead of pasting in an API key. From then on the platform holds a connection ID, runs Claude on the customer's behalf, and never holds the customer's key. Anthropic bills the customer directly for that usage.